**A daily job that usually does nothing**

At midnight UTC each day, by default, a cluster running an MCP tunnel with programmatic access (Workload Identity Federation) checks its server certificate. With more than 30 days left, nothing changes; inside that period, the certificate is renewed. The timing comes from `serverCert.cronSchedule` (`0 0 * * *`) and the threshold from `serverCert.renewBefore`. Automation does not remove the duty to watch expiry dates and verify that a renewal finished. Anthropic's Helm chart does this work with `setup renew-cert`, run by a CronJob named `fullname` with a `-cert-renew` suffix. Claude Platform MCP tunnels are in research preview.